**A teammate's notes say to run `ant auth print-credentials --access-token > /dev/null` when our Ruby job hits auth errors. Why print something just to throw it away?**

The useful part is a side effect. The Anthropic Ruby SDK doesn't renew the access token that `ant auth login` stores, but this command does: if the token has already expired, or expires within 2 minutes, it renews the token and saves the new one. Sending the output to `/dev/null` keeps the token out of your terminal and logs.

There's no need to restart the job afterward, because the SDK reads the new token on its next Claude API request. Watch for one exception: if the command warns that it couldn't renew the token, sign in again with `ant auth login`.